**Qonto in the Claude Marketplace**

Qonto is a plugin listed in the Claude marketplace at claude.com/marketplace/plugins/qonto, under the line "Manage your Qonto business finances from Claude." The listing calls the connection Qonto MCP and describes it as bringing the user's business account into Claude. The capabilities below become available once that connection is made.

The first group concerns reading the account. Claude can browse the user's Qonto transactions, statements, and bank accounts.

The second group covers the commercial records of the business. Claude can manage clients, products, and quotes. It can issue client invoices and credit notes and track them afterward. For invoices coming from suppliers, the listing says Claude can review those that are pending.

The third group concerns spending. Claude can manage three kinds of card, namely debit, virtual, and flash cards, and it can handle expense requests from the team.

One condition applies across all three groups. According to the listing, "Every action runs with the same access you already have in the Qonto app." Whether Claude is browsing a statement, issuing an invoice, or managing a card, the action is carried out with the access the connected user already holds in Qonto.